**`key_profile_mismatch`**

`key_profile_mismatch` is an error code that the Claude platform's Workspaces API returns with HTTP status 400. It signals that, after the request, the External Key and the Workspace would not have the same user profile. The rule behind it is that a key and its Workspace must have the same user profile, or both have none. Its details type is `KeyProfileMismatchErrorDetails`:

```
error_code: "key_profile_mismatch"
```